Redacta, a pseudonymisation plugin on the Claude marketplace, names the patient identifiers and personal data that it replaces with labelled tokens. The list includes NHS numbers, names, dates of birth, MRNs, emails, phone numbers and postcodes. For NHS numbers, the listing adds one detail about how they are checked: Redacta applies Modulus-11 validation to them.